One registered bucket fills two settings when a company on Claude Platform links an Enterprise Frontier Safeguards workspace to a customer's own Amazon S3 or Google Cloud Storage bucket. With the Admin API, the bucket is supplied twice in the request that creates the workspace. C# and Go code puts it in `SafeguardsStorage` and `TranscriptsStorage`, while Java and PHP code uses `safeguardsStorage` and `transcriptsStorage`. The underlying API fields are named `safeguards_storage` and `transcripts_storage`.